An Anthropic account executive was the contact for access to a research preview that opened in the AWS region `us-east-1` on April 7, 2026. The preview brought the Messages API to Amazon Bedrock, on AWS-managed infrastructure with zero operator access, and kept the first-party Claude API request shape. Its path was `/anthropic/v1/messages`. The endpoint was named Claude in Amazon Bedrock (`bedrock-mantle`).